An operations lead at a design agency wants to know what kinds of things her colleagues had Claude produce on a particular day. Her current method is asking around in team meetings and keeping a tally by hand.

The Claude API answers this with Get Artifact Activity, a beta organization analytics endpoint at `GET /v1/organizations/analytics/artifacts`. It returns the organization's artifact-creation activity for one given day, broken out by MIME type, the format label of each artifact, such as `text/markdown`. She passes the day as a UTC `date` and uses an API key with the `read:analytics` scope:

```bash
curl -G https://api.anthropic.com/v1/organizations/analytics/artifacts \
    -H 'anthropic-version: 2026-10-21' \
    -H "Authorization: Bearer $ANTHROPIC_API_KEY" \
    -d 'date=2026-09-01'
```

One request covers one day, so a weekly picture means seven requests with different dates.